An agile coach keeps seeing teams start too many tasks at once, and he wonders how a tracking tool might flag the pile-up. One design appears in the Canopy build plan (`prompts/canopy/BUILD_PLAN.md`), the specification of a JIRA-like app in Anthropic's archived repository anthropics/riv2025-long-horizon-coding-agent-demo.

On Canopy's Kanban board, each column header shows the column's name and its issue count. A column may have an optional WIP (work-in-progress) limit. If one is set, an indicator appears, and it turns red when the limit is exceeded. Setting that limit is one of the column actions in the plan. The others are adding an issue at the top or bottom of the column, renaming the column by clicking its name, clearing done items (which archives them), and deleting the column, which requires confirmation.